**A provisioning script adds a domain entry that the Bundle already has**

Picture a script that adds the same domain entry to a Bundle on every run, using the beta Claude Tag API that only Claude Enterprise organizations can call. On the second run the add is refused with status `409`, because an entry with identical `match` and `action` exists. The script should adopt that entry, since its effect is the same, and take the ID from `error.details.domain_id`. The code to test for is `domain_already_exists`.